**`tags[claude_apps][cost_code][]=` paired with `actor`**

Nothing follows the equals sign in `tags[claude_apps][cost_code][]=`, because it is a `claude_apps` filter with an empty value, written for a URL.

```
tags[claude_apps][cost_code][]=
```

When a Usage and Cost Analytics API request uses this filter and groups by `actor` rather than by the tag, the report shows who has usage with no tag value, for instance usage not assigned to a department. Your own tag key replaces `cost_code`. Reports with chat and session tags are in beta for eligible Claude Enterprise organizations.